Water filters, installation visits and a monthly cartridge plan are all sold by the same company, and one shared inbox takes every message about them. The developer has Claude sorting it, but a single "Purchases" label mixes warehouse work, technician work and billing work.

Well-defined user intent categories (labels for what the customer wants) are crucial for accurate ticket routing with the Claude API. These example categories separate the three kinds of work:

* **Order-related:** order status inquiries, shipping information, returns and exchanges, order modifications.
* **Service request:** installation assistance, upgrade requests, maintenance scheduling, service cancellation.
* **Account management:** password reset, account access issues, billing inquiries, subscription changes.

"Where is my filter?" becomes order-related. "Can someone fit it under my sink on Friday?" becomes a service request. "Move me to the yearly cartridge plan" is a subscription change under account management.